**When a check fails partway: branches in a Docker Compose CA switch for Claude Enterprise MCP tunnels**

An MCP tunnel in Claude Enterprise that lost its certificate authority (CA) can move to a new CA that setup added. On Docker Compose, three results can interrupt that move, and each has its own response. The commands run on the first host, in the install's deployment directory.

**The signature check prints something other than `OK`.**

```bash
sudo openssl verify -no-CApath -no-CAstore -CAfile data/ca.crt data/tls.crt
```

Run with OpenSSL 3, this command asks whether the CA in `data/ca.crt` signed the proxy's server certificate in `data/tls.crt`. Without `OK`, the switch ends there and no CA is revoked.

**The proxy log never reports a reload.**

```bash
docker compose logs --since 1h mcp-proxy
```

Repeat this command and look for `TLS certificate reloaded`. An entry dated before setup ran doesn't count; the time has to be later. If 2 minutes pass without a qualifying line, create the proxy and tunnel client containers again. Recreating them is the fallback on Docker Compose. Helm has no log watch at this step: it runs `kubectl -n mcp-tunnel rollout restart deployment/mcp-tunnel` as soon as verification succeeds.

**The fingerprints disagree.**

Print the install's CA fingerprint and give it to an Owner (Owner or Primary Owner), who compares it in claude.ai with the CA that setup added. A mismatch changes the repair: leave every CA unrevoked and replace the CA that setup created.

| Result | Response |
|---|---|
| No `OK` | Stop and revoke nothing |
| No reload line after 2 minutes | Create both containers again |
| Fingerprint mismatch | Revoke nothing and replace the CA that setup created |